**Why Claude answered an untagged thread reply in a mention-only channel**

A Slack channel can be set so that Claude Tag stays silent until a person tags it. Even so, members may see Claude respond to an untagged message inside a thread it has already joined. That is expected behavior, since the wait for a mention doesn't rule out replies in those threads. The option that works this way is **Only when @-mentioned**, found under the channel's **How Claude participates** setting.